# How to lay out a git repository for Claude Code 2.1.323

Several changes in Claude Code 2.1.323 (November 12, 2026) depend on how a checkout is built and where git-related commands run.

1. **Start from a plain clone.** Worktree creation was changed to refuse checkouts whose `.git` folders are links or contain hard links. Layouts made with git-new-workdir and copies made with `cp -al` are examples.

2. **Do not expect to manage worktrees from inside the sandbox.** On macOS and Linux, the sandbox began failing `git worktree add`, `git worktree move` and `git worktree remove` as read-only. A commit fails the same way in any worktree the session was not started in or given, including one located within the project.

3. **Expect prompts in bare-repository worktrees.** Outside auto mode and bypass, a skill's inline git commands were made to stop in bare-repository worktrees and similar folders until you allow them. In those same modes of work, outside auto and bypass, `/security-review` asks before Claude runs it.

4. **Configure `glab` outside the Bash sandbox.** These two forms fail read-only inside it:

   ```bash
   glab config set      # when used without --global or --host
   glab config edit --local
   ```

5. **Keep submodules in step if the repository is a marketplace or plugin.** Installs were changed to fail when a git submodule is on a commit other than the one its repository records. A related change made `claude plugin install` and `/plugin` report a warning, not success, if the plugin's install command writes to stderr.